**Finding the threads of a session in the Claude API**

A developer who has a session's ID and wants to see which threads that session contains sends a GET request to the session's path with `/threads` appended. In the Claude API's beta sessions API, the request looks like this, with the session's ID in place of `{session_id}`:

```http
GET /v1/sessions/{session_id}/threads
```

The name of this operation is List Session Threads.